**How to publish a whole directory as a Claude skill with Terraform**

The Anthropic Terraform provider's `anthropic_skill` resource manages a Claude skill, meaning a directory of files that has a `SKILL.md` at its root. The provider is in public beta, and its only official source address is `anthropics/anthropic`. These steps follow the resource documentation's example, which publishes a folder called `runbooks/`.

1. **Arrange the files.** Keep everything in one top-level directory and put `SKILL.md` at its root, as `runbooks/SKILL.md`.

2. **Match the names.** The directory's name must be the same as the `name` in its `SKILL.md`.

3. **Generate the `file` blocks.** The resource needs one `file` block per file, and a file left undeclared is missing from the next version, since a new version holds only declared files. A `dynamic "file"` block produces a block for every file under the directory:

```terraform
resource "anthropic_skill" "from_directory" {
  dynamic "file" {
    for_each = fileset(path.module, "runbooks/**")
    content {
      path   = file.value
      source = "${path.module}/${file.value}"
    }
  }
}
```

4. **Read the two arguments.** Here `path = file.value` is the file's location inside the skill, and `source` is the location on disk from which the file is uploaded.

5. **Know what state records.** For a file supplied through `source`, Terraform state keeps only its SHA-256 hash. The read-only `source_sha256` map exposes these hashes in lowercase hex, keyed by each file's `path`. The `source` argument is intended for binary or large files.

6. **Update the skill.** Changing a file publishes a new version. Changing the `name` in `SKILL.md` together with its directory has a different effect: it replaces the skill, and replacement deletes every published version.